Every call from Claude arrives at an auction house's private lot-catalog service, and every one is rejected for lacking a bearer token. The developer assumed the encrypted link would handle the login too.

It does not. An MCP tunnel on Claude Platform (research preview) delivers encrypted traffic to the upstream server, the private Model Context Protocol (MCP) server behind it, without authenticating to that server. This is true from Claude Managed Agents and from the Messages API alike.

When the upstream server wants OAuth or a bearer token, that credential is separate from the tunnel and is supplied exactly as for any other MCP server. In the Messages API, the MCP connector (the feature for calling remote MCP servers) has an `authorization_token` option in `mcp_servers` for this. The developer keeps the tunnel URL unchanged and passes the catalog's token through `authorization_token`.